**How skills added by the Claude desktop app show up in plugin usage**

The Claude desktop app adds skills to some of the Claude Code and Cowork sessions that it runs, among them the skills a member has enabled on their account and Anthropic's built-in skills. Use of these skills is gathered into one row of the Claude API's plugin usage report, `GET /v1/organizations/analytics/plugins`. An administrator should not assume members installed it, since in most cases they did not. The row's `plugin_name` is `anthropic-skills`.